**I'm new to RAG. I embed my documents and my users' questions with Voyage AI, then hand the matches to Claude. I call `embed()` the same way for both, with just the text and model. Am I missing anything?**

Yes: the `input_type` parameter. For every retrieval task, including RAG (retrieval-augmented generation), tell Voyage AI which kind of text it is embedding. Pass `input_type="document"` for the material you search over and `input_type="query"` for the questions. Do not leave the parameter out, and do not set `input_type=None`. Marking the type can create better dense vector representations for retrieval, which can improve retrieval quality.

In Python with the `voyageai` package:

```python
import voyageai

vo = voyageai.Client()
docs = vo.embed(["Rivers provide water and irrigation."],
                model="voyage-4", input_type="document").embeddings
query = vo.embed(["What do rivers provide?"],
                 model="voyage-4", input_type="query").embeddings[0]
```